Cloud account access controls determine who can use Claude when Claude is used on a cloud platform. These controls belong to the cloud account, and identity and access management, abbreviated IAM, is an example of them. An administrator whose company reaches Claude through a cloud platform therefore looks at that account's access controls, and at the Claude documentation page for that specific platform, to learn who has access.